**Service account token for the Claude Tag GitLab connector**

A personal access token issued from a dedicated GitLab service account is the recommended credential for Claude Tag's GitLab connector. The reason is coverage: the service account is one identity, and it reaches every GitLab group that it has been added to. It is not the only accepted type. Project access tokens and group access tokens also work when Claude needs just a single project or a single group.